On Monday morning, a support engineer finds that the company's transcription bot stopped getting into sessions over the weekend. The log shows only a number, 1004, and he needs to know whether the credentials are missing, mistyped or simply too old.

The bot runs on the Zoom Video SDK for Linux, and the partner-built Zoom plugin's guide (anthropics/knowledge-work-plugins) lists these codes for success and authentication:

| Code | Name | Description |
|---|---|---|
| 0 | Success | Operation succeeded |
| 1001 | Auth_Error | Authentication failed |
| 1002 | Auth_Empty_Token | No token provided |
| 1003 | Auth_Wrong_Token | Invalid token |
| 1004 | Auth_Expired_Token | Token expired |

His 1004 is Auth_Expired_Token, so the token has expired. A missing token would correspond to 1002 and an invalid one to 1003, while 1001 says only that authentication failed. A 0 in the log means the operation succeeded.